Before Tomás writes a nightly reporting job, he wants a quick terminal check that his company's key can pull skill numbers at all. He does not want to work out dates or filters yet.

The simplest call to the Claude API's Get Skill Usage endpoint needs no query parameters, because `date`, `filter[]` and `group_by[]` are all optional. Two headers are enough:

```bash
curl https://api.anthropic.com/v1/organizations/analytics/skills \
    -H 'anthropic-version: 2026-10-21' \
    -H "Authorization: Bearer $ANTHROPIC_API_KEY"
```

The endpoint reports per-skill usage for the organization, and a working call returns status 200 with a JSON body. For the test to succeed, Tomás's organization must be on a Claude Enterprise plan, and the key stored in `ANTHROPIC_API_KEY` must have the `read:analytics` scope.